**Q: Several people on my team edit our federation rules. Does the Claude API's update response say anything about when a rule was changed and by whom?**

Yes. The rule object returned by the beta Update Federation Rule endpoint (`POST /v1/organizations/federation_rules/{federation_rule_id}`) has three timestamps, `created_at`, `updated_at` and `archived_at`. Each is paired with an actor field: `created_by_actor_id`, `updated_by_actor_id` and `archived_by_actor_id`. The example response shows them like this, with placeholder actor values:

```json
{
  "created_at": "2024-10-30T23:58:27.427722Z",
  "created_by_actor_id": "created_by_actor_id",
  "updated_at": "2024-10-30T23:58:27.427722Z",
  "updated_by_actor_id": "updated_by_actor_id",
  "archived_at": "2019-12-27T18:11:19.117Z",
  "archived_by_actor_id": "archived_by_actor_id"
}
```

The archive fields are part of the object's shape, but an archived rule cannot be updated. That request returns 400, and you create a new rule instead.